# Support reply: "I changed my cost code and the export still shows the old one"

Hi Dana,

The export reads tags from the Compliance API, and what you're seeing matches how that API reports them for local sessions, meaning sessions on your own machine.

Some background first. Tags are labels such as a cost code. In eligible Claude Enterprise organizations, you can set them on a local Claude Code or Cowork session, provided the session isn't part of a claude.ai project. The list, retrieve, and messages endpoints for local sessions each return them, in the same format used for a chat's `tags` object:

```json
"tags": {
  "cost_code": "CC-4410"
}
```

That object is a copy of the tags that went out with the session's most recent retained Claude API call. You edited the code after your last message, so no call has carried the new value yet. Once the session makes its next call, the API will report it. We also can't look up the edit in the Activity Feed, since tag changes on local sessions aren't recorded there. Our sync picks up changes by polling the session list with overlapping `updated_at.gte` windows.

You also asked about two sessions showing `{}`. An empty object has several possible explanations, including these:

- The latest call was sent with no tags.
- The latest call was made in a claude.ai project.
- The organization that ran the session isn't eligible for tags.
- That organization uses a customer-managed encryption key.

Your other sessions in the same organization do show codes, so the first two are the ones to check.

Regards,
Internal tools